**Haiku's narrow role: `claude-haiku-5-5`**

Haiku, with the model ID `claude-haiku-5-5`, is reserved for tasks that are both simple and speed-critical; deciding whether a text is positive or negative is a representative one. It is not a general-purpose default on the Claude API, a role held by `claude-opus-5-6`. Input costs $0.10 per 1M tokens, and output costs $0.50 per 1M tokens.